**The dataset-generation prompt in "Claude with Amazon Bedrock"**

The dataset-generation prompt in Claude Academy's "Claude with Amazon Bedrock" course asks Claude to write test cases for a prompt evaluation. It has four parts: the kind of task wanted, a limit on scope, an example output format, and the number of objects. In Python it reads:

```python
prompt = """
Generate 3 AWS-related tasks that require Python, JSON, or Regex solutions.

Focus on tasks that can be solved by writing a single Python function, 
a single JSON object, or tasks that do not require writing much code.

Example output:
[
    {
        "task": "Description of task"
    },
    ...additional
]

Please generate 3 objects.
"""
```